The changelog for a chess-puzzle hint generator has a template row labeled "data handling," and the developer has just added a setting that makes Claude Opus 5.6 spend fewer tokens on easy puzzles. What goes in the row?

The setting is the effort parameter, which trades response thoroughness against token efficiency within a single model. On the Messages API it is sent as `output_config.effort`; in the Python SDK it is this argument to `client.messages.create`:

```python
output_config={"effort": "medium"}
```

The row needs two entries, both for `/v1/messages` with `effort`. HIPAA status is eligible. Zero data retention status is also eligible, with the condition that restrictions apply to Covered Models. That condition is attached to the zero data retention entry, so the row should keep it there.